When a tool finishes within seconds, the simpler design on the Claude Messages API is to let it finish and return its outcome in one ordinary `tool_result` block. Splitting the answer into an immediate placeholder and a later result usually adds a request and a response to the conversation. That split is what async tools provide, and it suits custom tools whose calls last minutes, such as a build.